The configuration file for a shipyard's Claude overview tool maps each kind of lookup to its own permission name, and a startup check refuses to run unless the credential holds every one. An administrator hands over a key with a single view-only permission, and the check rejects it.

That check is too strict if the permission is `read:org_audit`. On the Claude Platform Compliance API, this read-only audit scope covers every read endpoint. It stands in for `read:compliance_activities` on the Activity Feed (`GET /v1/compliance/activities`), and for `read:compliance_org_data` on the organizations, roles, groups, effective-settings and Security posture endpoints. That is why 403 messages from read endpoints include it:

```text
Needed one of: ['read:compliance_activities', 'read:org_audit']
```

The developer changes the check to pass on either the specific scope or `read:org_audit`. Being read-only, it doesn't extend to delete endpoints, which name their required scope under `Needed:`.